The Claude API's List Workspaces For Service Account endpoint accepts an optional `anthropic-version` header and authenticates through an `Authorization: Bearer` header. The example request sends both:

```bash
curl https://api.anthropic.com/v1/organizations/service_accounts/$SERVICE_ACCOUNT_ID/workspaces \
    -H 'anthropic-version: 2026-10-21' \
    -H "Authorization: Bearer $ANTHROPIC_API_KEY"
```

Although the shell variable is named `$ANTHROPIC_API_KEY`, the bearer value must be an OAuth access token with the `org:admin` scope. An Admin API key is not accepted.